**Which dimensions to divide by when normalizing Claude's coordinates**

Three sizes exist in a pipeline that resizes images before uploading them to the Claude API: the original, the version uploaded, and the version Claude pads to multiples of 28 pixels. Only the uploaded version's dimensions are correct for normalizing. If normalization is unnecessary, use Claude's numbers on that uploaded image as they are. Both paths start by asking for pixel coordinates by name, as in "Return the click point for the Submit button as `[x, y]` in pixel coordinates."